**Why a silent MCP tool call fails in Claude Code**

A tool call that sends neither a response nor progress fails after five minutes by default if the Model Context Protocol (MCP) server is an HTTP, SSE, WebSocket, or claude.ai connector server. On stdio servers Claude Code waits 30 minutes, and IDE and SDK in-process servers are exempt from idle limits. To give one server more room, set a longer `timeout` in its configuration entry, which lets its calls idle for that duration. The idle limit itself is changed with `CLAUDE_CODE_MCP_TOOL_IDLE_TIMEOUT`, in milliseconds, where `0` means no limit.